# Readiness checklist for the Claude apps gateway AWS example

Go through these items before provisioning Claude apps gateway on AWS with Amazon Bedrock as the model upstream. The gateway is the private HTTPS endpoint through which Claude Code sessions reach Claude models, and this example is one to adapt rather than a supported production deployment.

**Account and local tools**
- Your AWS account is allowed to create the example's resources.
- AWS CLI v2 is installed, and you have authenticated it.
- Docker is installed on your local machine.

**Network**
- The VPC contains two or more private subnets, spread across different Availability Zones. A pair in the same zone is not enough, because the internal load balancer requires subnets in two zones.
- A NAT gateway provides outbound internet access. The gateway needs this egress to reach both Bedrock and your identity provider.

**Hostname and certificate**
- The gateway has a TLS hostname. Typically this is an internal DNS name in a Route 53 private hosted zone that points at the load balancer.
- An ACM certificate exists for that name. It can be imported, or issued by AWS Private CA.

**Sign-in**
- An Okta OpenID Connect (OIDC) web application is registered with the redirect URI `https://<gateway-host>/oauth/callback`, where `<gateway-host>` is the gateway's hostname.

It's convenient to settle the hostname first, since both the ACM certificate and the Okta redirect URI contain it.